A technical writer embedded with an engineering team hears that the developers are getting an AI assistant and asks whether it is useful for anything besides writing programs. At MagicSchool, a K-12 AI platform, engineers use Claude Code in a wide variety of ways, according to Chris Rohlfs, Staff Data Scientist for AI Trust, Safety, and Quality. Some hook it up to Notion and Linear for project management. Rohlfs himself uses it for work close to the writer's own: creating and simplifying documentation, or checking that content follows MagicSchool's style guides. Some team members have gone further and assigned it tickets. Rohlfs specified that these were simpler, low-stakes tickets, and he said Claude Code handled them without incident. He gave these examples in a Q&A with Anthropic, where he called Claude Code an integral part of MagicSchool's AI Assisted Coding initiative.